**Certificate errors are blocking our git marketplace. Can't I just set `http.sslVerify` to `false` like I would for a normal clone?**

That won't work here. Claude Desktop on 3P keeps verifying certificates when it clones a git plugin marketplace, even with `http.sslVerify` set to `false`. It makes no difference whether you set it for every address or only for the marketplace's address.

Fix the certificate problem itself, starting from the reason in the banner on the **Plugins** page. For example, on Windows, `CRYPT_E_NO_REVOCATION_CHECK (0x80092012)` can be resolved by having a TLS-inspecting proxy issue certificates with a reachable certificate revocation list address. If the host's certificate authority is one that Claude Desktop distrusts, you can give the host a certificate from another authority.